**Decision guide: `workflow-hardening.yml` failed in anthropics/claude-code**

The anthropics/claude-code GitHub repository has an automated check, `.github/workflows/workflow-hardening.yml`, for the security protections on jobs that call Claude. The repository's CLAUDE.md describes when it fails and what to do. Skipping or weakening the check is ruled out in every case.

**Is the failure about the network allow list?** The allow list is `.github/egress-firewall.yaml`, which names the hosts that jobs calling Claude may reach on top of any that GitHub's firewall allows by default. The check fails if the list is missing, is empty, names a host with `*`, or is not in this mode:

```yaml
mode: enforce
```

That setting is what makes the firewall block all other hosts, so restore it if it changed. When a job needs a new host, add it as the file's header directs.

**Is the failure about a job?** The check looks at jobs that run the Claude Code action or mention `ANTHROPIC_FEDERATION_RULE_ID`. It fails when such a job breaks either of two protections: the egress-firewall runner (`runs-on: ubuntu-24.04-firewall`) or auto permission mode (`--permission-mode auto` in `claude_args`).

- If the job can meet the protection, change the job so that it does.
- If the job cannot meet it, add the job, together with the reason, to the matching exemption table in `.github/scripts/check_workflow_hardening.py`.
- If the job goes into `EXEMPT_FROM_AUTO_MODE`, it must set no permission mode at all.

**Did the check pass?** A pass does not cover everything. The check cannot see a job that calls Claude in another way, so CLAUDE.md asks for new workflows to be checked by hand too.